**Q: Comparing Claude's browser use and computer use tools. Which is heavier to declare, and do I add the tool use system prompt on top?**

Browser use is heavier. With default members (the individual tools inside a toolset), `browser_toolset_20260801` adds about 6,600 input tokens to a request, while `computer_toolset_20260801` adds about 4,500.

Don't add the system prompt separately. The Claude API automatically includes a special system prompt that enables tool use when tools are present, and both figures already cover it along with the member tool definitions. Adding it again would double count. Otherwise, both tools follow standard tool use pricing, where tool definitions and tool results count toward the request's tokens.